A team's Go service summarizes warehouse shift reports with the Claude API. After a refactor, the config loader leaves the model name blank. The developer inspecting the outgoing JSON expects to see an empty `model` value, but the key isn't there at all.

The Anthropic Go SDK produces this result by design of its struct tags. Maps, slices, string enums (such as `Model`) and structs other than `time.Time` are tagged `omitzero`. When such a field holds its zero value, the SDK leaves it out of the body or query, even when the field is required. An unset `Messages` slice disappears in the same way. The SDK also doesn't check that required body or query fields were set, so the developer assigns them explicitly:

```go
params := anthropic.MessageNewParams{
	Model:     anthropic.ModelClaudeOpus5_6,
	MaxTokens: 1024,
	Messages: []anthropic.MessageParam{
		anthropic.NewUserMessage(anthropic.NewTextBlock("hello")),
	},
}
```